# Team conventions that a plugin seems to ignore

Grace, a mobile developer, put her team's coding conventions in a `CLAUDE.md` file at the root of their Claude Code plugin. Claude shows no sign of having read them.

Claude Code doesn't load a `CLAUDE.md` at the plugin root. Running `claude plugin validate .` in the shell from the plugin directory reports the problem with this warning:

```text
CLAUDE.md at the plugin root is not loaded as project context
```

The way to include instructions in a plugin is a skill: a `SKILL.md` file in its own directory under `skills/`, with a `description` that tells Claude when to use it. Grace moves her text to `skills/conventions/SKILL.md`:

```markdown
---
description: Team coding conventions. Use when writing or changing app code.
---

Follow the naming and layout rules below.
```

She then runs `/reload-plugins` to load the new skill.